**AWS Startup Advisor: Architecture Advice and Credit Questions**

AWS Startup Advisor is one of the plugins listed in the Claude marketplace on claude.com. Its listing opens by saying that the plugin "puts an AWS Startups Solutions Architect in your coding assistant." The description casts the plugin as an architecture adviser for startups, and it places that adviser inside the coding assistant a developer uses.

The first capability in the listing is a recommendation. The plugin is said to propose the smallest architecture that fits three things about the startup:

1. its stage,
2. its credits, and
3. its team.

The target the listing names is the smallest design that still fits, and the fit is judged against all three factors. Once a recommendation exists, the listing says the plugin can scaffold it. In software work, scaffolding means generating the starting structure of a project so that development can continue from there.

Credits come up a second time in the listing, in a different role. Besides treating a startup's credits as an input to the architecture recommendation, AWS Startup Advisor is described as answering questions about eligibility for AWS Activate credits. The listing adds that the plugin finds startup offers the user can use. A founder could therefore bring two kinds of question to the same plugin: what to build given the credits on hand, and whether the company is eligible for AWS Activate credits. All of these capabilities are claims made in the plugin's marketplace listing.